The Okta administrator at a furniture retailer receives a one-line ticket: let the assembly-instructions rewriter log in to Claude through us. He replies by asking what he is actually supposed to create.

The ticket describes Workload Identity Federation (WIF) for the Claude API, in which the rewriter exchanges an Okta-signed token for a short-lived Anthropic access token. The Okta side has two parts.

First, he creates a service application. In the Okta Admin Console, this is a new app integration of type **API Services** (OIDC, machine-to-machine). He notes the generated **Client ID**, which becomes the token's `sub` claim.

Second, he configures an authorization server, either the default one or a new custom one. It needs an audience (`https://api.anthropic.com`), a scope, an access policy, and any custom claims to match on.

Exact navigation depends on the Okta org configuration and admin console version.